An analyst at a think tank keeps a spreadsheet of the research add-ons her team might use with Claude. For one candidate, which covers the regulation of children's digital safety, she needs the exact names of everything it can call.

The candidate is neimo., k-ID's regulatory research assistant, a plugin in the Claude marketplace. Its listing names 15 tools, the individual functions that the plugin provides:

```
compare_regulations
discover_sections
fetch_source_content
get_metric_glossary
lookup_legal_horizons
lookup_market_insights
lookup_online_safety_resources
lookup_recent_updates
lookup_regulation
lookup_regulation_events
lookup_state_laws
market_profile
search_kb_semantic
search_primary_sources
submit_feedback
```

When she copies the names, two details help her check the entry. Seven of the 15 begin with `lookup_` and two begin with `search_`. Also, `lookup_regulation` and `lookup_regulation_events` are separate tools, so each needs its own row. The list appears under "Tools" on the neimo. marketplace page.